**`include_inherited=true` on Claude Tag Slack reads**

`include_inherited=true` is accepted by four Claude Tag endpoints in Anthropic's beta Organization API: List Slack Channels, Get Slack Channel, List Slack Workspaces and Get Slack Workspace.

```
GET /v1/organizations/claude_tag/slack_channels
GET /v1/organizations/claude_tag/slack_channels/{id}
GET /v1/organizations/claude_tag/slack_workspaces
GET /v1/organizations/claude_tag/slack_workspaces/{id}
```

With it, `settings` holds what applies in each channel or workspace. The request fails with 503 rather than resolve against a settings level that could not be read. On the two list endpoints, a `page` cursor resumes only a request that has the same `include_inherited` value.